The `--features anthropic/schemars,serde/derive` flag enables the two crate features used for typed structured outputs in the Claude Rust SDK: `schemars` on the `anthropic` crate and `derive` on the `serde` crate. It belongs to the command that adds all three crates:

```bash
cargo add anthropic schemars serde --features anthropic/schemars,serde/derive
```

After running it, a project can derive `Deserialize` and `JsonSchema` on a type and name that type in `client.messages().parse::<T>()` to receive Claude's JSON response as a Rust value.